**We turned on the block for other accounts, yet an employee opened his personal Claude account in a browser and on his phone. Did the setting fail?**

It worked as designed. **Block other accounts after a member signs in**, the switch in the Enterprise Admin Console, acts only inside Claude Desktop. Sign-ins elsewhere, such as claude.ai in a browser and the mobile apps, fall outside it. Within Claude Desktop the block is tied to a computer login, so a different computer login on the same device isn't covered either. His browser and phone sessions were never in scope for this switch.